`single-loop/inventory.tsv` is the file in which the audit step of Anthropic's single-agent-loop-kit records the agents of a multi-agent system. Claude creates it by copying `templates/inventory.tsv` from the skill's folder into the repo, then adds one row per agent, keeping each cell on one line and separating items with semicolons. Its columns are `agent`, `owner`, `prompt`, `tools`, `invoked_by`, `returns`, `talks_to_user`, `context_read`, `traffic`, `chains_with`, `evals`, `verdict`, `evidence` and `confidence`. The inventory is the backing record; the person reads the plan, not this file.